**What does `Remote Control not started here` mean in Claude Code?**

*I opened a new terminal tab, resumed the conversation I'd been working on, and got this message. My original tab is still open.*

The notice appears when you resume a conversation in a second terminal while the first terminal still has Remote Control switched on. Remote Control, which links a local Claude Code session to claude.ai/code or the Claude mobile app, has stayed with the first terminal.

To shift it over, type this in the second terminal:

```
/remote-control
```

Remote Control then moves to the new tab.